**Standard and Premium seats on Claude Team plans**

A Standard seat on a Claude Team plan provides the base features, usage limits, and access to Claude Code. A Premium seat contains everything that Standard does and adds higher usage limits. These two are the seat types that Team plans offer, and because Premium builds on Standard, members on either type have Claude Code access.